**I assumed every background session gets its own worktree, but one of mine edited my files directly. When does that happen?**

Claude Code normally moves a background session into an isolated git worktree before it edits, but Claude skips the worktree in five situations:

- You moved an already open session to the background with `←` or `/background`. It keeps editing files where it was already working.
- The session is already inside a linked git worktree.
- The file being edited is inside a linked git worktree, such as one the session or its subagent created with `git worktree add`.
- The working directory isn't a git repository and no `WorktreeCreate` hook is configured.
- The write is outside the working directory.

Also check whether `worktree.bgIsolation` is set to `"none"`, which turns isolation off.